**Does this upload need a scale factor?**

Take two files bound for a Claude API model outside the Claude 4.7 and later group, where the caps are a 1568 px long edge and 1568 visual tokens (the unit of image cost). A 1280x720 frame costs 46 × 26 = 1196 tokens, so a click point that Claude returns can be plotted on it untouched. A 1200x1200 photo costs 43 × 43 = 1849, gets downscaled first, and yields positions on the smaller copy that have to be mapped back. The deciding factor is whether the image is within the called model's long-edge and visual-token limits.